The lifecycle of Claude Fable 5.2 (`claude-fable-5-2`) is described by a status and two dates. Anthropic released the model on November 9, 2026, and gave it the status Active (latest). For retirement, the stated timing is "not sooner than November 9, 2027," which sets the earliest possible day and does not schedule a retirement for that day.